orders-to-ship is a skill in Order Management for Etsy, a Claude marketplace plugin for handling Etsy orders in chat. It shows the open Etsy orders that still need to be shipped, with the most urgent first, and includes ship-by dates and personalization. The skill is meant for when a seller asks what to ship today or which orders are late, open or pending.